A genealogy app's agent searches a digitized parish archive, and one query can return an entire register transcription. The developer has begun writing a wrapper that cuts long results into pieces before the agent sees them.

Claude Managed Agents (beta) already handles oversized results from tools reached through its MCP connector, which links an agent to Model Context Protocol servers. The threshold is 100,000 characters, roughly 25,000 tokens. An MCP tool output longer than that is saved automatically as a file in the sandbox. In place of the whole register, the model gets a shortened preview together with the path to the file, and it can open that file to read everything. A 240,000-character transcription is therefore still fully available to the agent, without the home-made wrapper.